**Q: New to MCP here. How does my client know whether it's safe to send `skills/list` to a server? Do I just try it and catch the error?**

Check the server's declaration first. SEP-2640, the MCP Skills Extension proposal (created 2026-04-23), has every server that declares the extension, identified as `io.modelcontextprotocol/skills`, implement both `skills/list` and `skills/get`. The first method enumerates the server's skills, and the second returns one skill's entry by URI. A client issues those calls only after it has seen the declaration, at which point it can rely on both being available. The listing may still be empty or partial. This arrangement also covers older software: a client written before the extension existed never issues either call.